At a print shop, Claude reads customer emails and produces job tickets that must fit a schema, the fixed structure the developer supplied. Tools then queue the job on a press. The developer has written a repair function that patches malformed tickets, fills the gaps and queues them anyway.

One Claude API signal should stop that function from running. When a response's `stop_reason`, the field explaining why generation ended, is `schema_enforcement_failed`, the output never matched the schema. The right handling has two parts: discard the output, and run no tools from that response. In Python the test goes ahead of any parsing or tool execution:

```python
def usable(response) -> bool:
    if response.stop_reason == "schema_enforcement_failed":
        return False  # discard the output, run no tools
    return True
```

This is unlike `tool_use`, the value that means Claude wants a tool executed.